A university IT developer, Hannah, is training student workers to write tools with the MCP Python SDK, and she wants one finished sample that shows what Claude needs to read. In this SDK the docstring, the triple-quoted text in a tool's function, becomes the description Claude sees. The docstring of a room-search tool named `find_available_rooms` makes a good model:

```python
"""Find rooms that are available for one hour and seat enough people.

Use this tool to get a valid room ID before calling book_room.
Do not use this tool to see who booked a room.
It returns each room's ID, name, and seat count but no equipment details.
"""
```

The first sentence gives the job, the next two say when and when not to use the tool, and the last states a limit. Asked for a room with a projector, Claude can list the available rooms and explain that the tool doesn't show which ones have projectors.